Work items in Claude Managed Agents, specifically an environment's self-hosted work items, have no webhook event type. The webhook system, through which Anthropic POSTs state changes to your HTTPS endpoint, reports on the environment object itself with `environment.created`, `environment.updated`, `environment.archived` and `environment.deleted`. None of those four describes a work item, and no other `data.type` value covers them. Subscribing an endpoint to every environment event therefore still yields no notification about self-hosted work items.